When you write a pinned Agent Skill version into a JSON or YAML file for the Claude API, put quotes around it, including values that appear to be numbers. The reason is that a Skill version ID is a string in every case. To find the ID you need, read it from the create-version response after uploading a version, or look it up with the List Skill Versions API.